**Reworking a design built on advisors or dynamic workflows**

A multi-agent system that depends on advisors, on dynamic workflows, or on the `multiagent_20261001` type needs a redesign before it moves to Amazon Bedrock. None of the three is available in the Claude Managed Agents beta there, even though guides written for the Claude API describe them. A single multiagent type remains for agents that work together on Amazon Bedrock, and it is `coordinator`.